When two matching Claude apps gateway policies set different environment variables, a user in both groups gets each variable, and when both set the same variable, the policy higher in the `policies` list wins. This by-name merging applies to `env` and equally to `modelOverrides` and `skillOverrides`. For `desktop` keys other than `managedMcpServers`, the base `desktop` block's rules govern instead. All of this describes `policy_mode: layered`, which requires every gateway replica to be on Claude Code v2.1.316 or later.